"I blocked that tool, and it still runs," reports Tomás, who administers Claude Desktop on 3P for an architecture studio. He wrote the lock in `orgPluginSettings`, the key that locks tool permissions on MCP servers from plugins (since version 1.8089.0). Months earlier, a colleague had also listed the same server in `managedMcpServers`.

The overlap explains the symptom. When a `managedMcpServers` entry is for the same server, the `orgPluginSettings` entry is ignored. Sameness is judged by URL, and otherwise by name. Tomás should move his locks into the `toolPolicy` of that `managedMcpServers` entry.

One exception exists. On an operating system where that local (`stdio`) `managedMcpServers` entry has no `command`, the `orgPluginSettings` entry does apply. If the studio's entry is local and lacks a `command` on one of its operating systems, the lock he first wrote takes effect on those devices.